A pull request at a weather-alert service proposes consolidating Cloud KMS keys: point every bucket at one shared key, disable old key versions, strip `prevent_destroy` so Terraform stops objecting, and recreate a grant with `-replace`. One affected bucket came from `customer-bucket-setup-gcs.tf`, the file that sets up customer-owned storage on Google Cloud Storage for Enterprise Frontier Safeguards (beta).

The reviewer should exclude that bucket entirely. Its default key must stay the one the file created. Disabling or destroying that key or any of its versions, or removing the key's grant to Cloud Storage, would make the objects unreadable. The Terraform shortcuts are ruled out as well: `prevent_destroy` stays in the file, and neither `terraform taint` nor `terraform apply -replace=...` should be run on a grant. Changing what the file created can lose data or end Anthropic's access to the bucket.